**Q: Which tools come with Claude's Microsoft 365 plugin? Exact names, please.**

The Claude marketplace listing for the Microsoft 365 plugin shows seven tools:

```
sharepoint_search
sharepoint_folder_search
outlook_email_search
outlook_calendar_search
find_meeting_availability
chat_message_search
read_resource
```

Five of the names end in `_search`: `sharepoint_search`, `sharepoint_folder_search`, `outlook_email_search`, `outlook_calendar_search`, and `chat_message_search`. The other two are `find_meeting_availability` and `read_resource`. Two of the names begin with `sharepoint_` and two begin with `outlook_`. The plugin as a whole gives access to SharePoint, OneDrive, Outlook, and Teams directly in Claude.